**Fixing the "on-demand throughput isn't supported" error**

An HTTP 400 from Amazon Bedrock can carry the following text:

```text
Invocation of model ID anthropic.claude-opus-5 with on-demand throughput isn’t supported. Retry your request with the ID or ARN of an inference profile that contains this model.
```

Most AWS regions return an error of this kind when the request names a Claude model by its bare base ID. For Claude Opus 5, adding a routing prefix to form `global.anthropic.claude-opus-5` supplies the inference profile ID that the message asks for. The profile's full ARN works as well.